**Claude Cowork's OpenTelemetry stream**

Claude Cowork lets admins configure an OTLP (OpenTelemetry Protocol) endpoint in Organization settings. The agent then streams every tool invocation: tool name, MCP server, parameters, success or failure, and duration, alongside user identity and session context. Anthropic's CISO guide to agentic AI, by Deputy CISO Jason Clinton, calls this stream the native monitoring path. The guide also warns that, at the time it was written, Claude Cowork activity was not captured in Anthropic's Compliance API or formal audit logs, and it acknowledges that this is an important customer need.